**I'm new to this. Can our staff just log in with their Google accounts in Claude Desktop, rather than us handing out a credentials file?**

Yes. Claude Desktop on 3P has a Vertex connection key for this, `inferenceVertexOAuthClientId`, shown in the app as "Google OAuth client ID". It is a string and has been available since version 1.2581.0. Give it the ID of a Desktop-app OAuth client, and the app enables Sign in with Google in place of a credentials file.

How you deliver the key matters. A value from a bootstrap server applies only after the user approves it, unless machine-scoped device management set that server's address; `trustBootstrapDelivery` overrides that default. From an MDM profile, the local configuration file or the Enterprise Admin Console, it needs no approval.